**Code review: one effort request, several deployment targets**

The change under review adds this Python SDK call to the Messages API, using effort to limit how many tokens Claude spends. It runs on the Claude API today, and the author plans to send the same model and effort setting through other platforms.

```python
client = anthropic.Anthropic()

response = client.messages.create(
    model="claude-opus-5-6",
    max_tokens=4096,
    messages=[
        {"role": "user", "content": "Compare two database indexing strategies"}
    ],
    output_config={"effort": "medium"},
)
```

**Comment 1, Google Cloud and Foundry.** Claude Opus 5.6 is covered on Claude Models on Google Cloud (Google managed) and Microsoft Foundry (hosted on Anthropic). These two share one effort list, for the Messages API only: Claude Fable 5.2, 5.1 and 5; Claude Mythos 5.2, 5.1 and 5; Claude Opus 5.6, 5.5, 5, 4.8, 4.7, 4.6 and 4.5; Claude Sonnet 5.6, 5.5, 5 and 4.6; and Claude Haiku 5.5.

**Comment 2, Azure hosting.** Microsoft Foundry (hosted on Azure) does not list Claude Opus 5.6. Its Messages API effort models number seven: Claude Opus 5.5, 5 and 4.8, Claude Sonnet 5.6, 5.5 and 5, and Claude Haiku 5.5, with no Fable or Mythos entry. Please pick one of those for that target.

**Comment 3, bedrock-runtime.** Amazon Bedrock (bedrock-runtime) is fine for this model. It lists effort for the Messages API only, and its seventeen models match the list in comment 1 with Claude Mythos 5 removed.

**Comment 4, data handling.** For the record, effort is HIPAA eligible and eligible for zero data retention, with restrictions on Covered Models. The endpoint this applies to is `/v1/messages` with `effort`.